A university lab has run data-cleaning agents on its cluster for more than two years. A reminder says that the certificate generated at install time is close to its end date, and the graduate student in charge is looking for a renewal procedure.

In a self-hosted Claude Managed Agents install on Kubernetes, that is the dispatcher's certificate, valid for 825 days. The dispatcher polls the server for work and gives each session its own sandbox pod. Renewal reuses part of the install. Return to the install step "Create the sandboxes' namespace and certificate," repeat its `openssl` command, and repeat the two `kubectl` commands that follow it. Then restart the dispatcher:

```bash
kubectl -n cma rollout restart deployment/cma-dispatcher
```

The student should do all of this before the current certificate expires.